**Custom `git` scripts on a Claude Code self-hosted runner**

A custom `git` script placed in git's place on a self-hosted runner was affected by Claude Code 2.1.345 (December 10, 2026). That release made a breaking change to what Claude Code passes to git. If the script blocks whatever it doesn't know, both sessions and plugin installs can fail on the runner.